**Does my Claude prompt need to be polished before I build an evaluation around it?**

No. A simple first version keeps things manageable. The Claude Academy course "Claude with Amazon Bedrock" has a fairly specific goal for its example prompt: return AWS-specific Python code, a JSON configuration, or a regular expression, and nothing else. Even so, the first version, called "Prompt v1", is a one-line Python f-string template:

```python
prompt = f"Please provide a solution to the following task: {task}"
```

The `{task}` placeholder is filled with the task description. This version doesn't mention AWS, the three output types, or the code-only requirement, yet it is the starting point for the course's evaluation workflow.